**Claude Code session ends after a developer refuses gateway settings**

An interactive Claude Code session that closes right after a developer rejects a prompt about managed settings is behaving as designed. Settings from a Claude apps gateway policy arrive over the network, so some of them need the developer's consent. Claude Code responds to a refusal by exiting the session instead of applying the policy. The prompt involved is the security approval dialog.